**Preparing a build job that runs `ant` against Amazon Bedrock**

A build job that should reach Claude through Amazon Bedrock needs an environment free of competing settings. Remove `ANTHROPIC_API_KEY`, `ANTHROPIC_AUTH_TOKEN`, `ANTHROPIC_PROFILE`, Workload Identity Federation variables and other cloud platforms' settings, and don't pass `--profile`. Each of these takes precedence over a Bedrock region and can redirect the call. As long as `AWS_BEARER_TOKEN_BEDROCK` is absent, the signature comes from the default AWS credential chain. What selects the `bedrock-runtime` endpoint, in the latest `ant` CLI version, is either the `--bedrock-region` flag or the `ANTHROPIC_BEDROCK_REGION` variable.